Jonas, a data analyst, added his own tool server to Claude Code's configuration on the department's compute machine. When he connects to that machine from the Claude desktop app, his server doesn't load. His administrator, meanwhile, wonders whether the company's approved servers must be reachable from the compute machine.

Both questions concern `managedMcpServers` in Claude Desktop. In an SSH remote session, Claude Code runs on the remote host, and this key reaches the host as a Claude Code managed setting. That setting keeps the session from loading MCP (Model Context Protocol) servers that users define in Claude Code's own configuration on the host, which explains Jonas's missing server. The managed MCP servers themselves are reached from the device, the computer running Claude Desktop, so that is the connection the administrator should check.